**Q: I've got a pile of clips I shot myself. Am I right that with HeyGen's HyperFrames connector for Claude I supply the footage and the agents handle the cutting?**

Yes, that matches how HeyGen describes it in the Claude marketplace listing for HyperFrames. You bring your own footage, and agents cut and trim it. Their work goes beyond trimming, though. According to HeyGen, the agents can also add motion effects, animated titles, hooks and transitions to your video. So the split HeyGen lays out is that the clips come from you, while the agents shorten them and layer on those additions. These capabilities are HeyGen's own claims about HyperFrames, as stated in its listing.